**Q: I assume Claude finishes the DCF model first and then goes back to annotate where the inputs came from as a last step. Is that how the dcf-model skill works?**

That order is the one the skill forbids. The dcf-model skill in Anthropic's financial-services repository, used to build discounted cash flow (DCF) models in Excel, tells Claude: "Add comments AS CELLS ARE CREATED. Do not defer to the end." Following the xlsx skill, every hardcoded value, meaning a typed-in input and not a formula, must have a cell comment documenting where it came from, in this format:

```
Source: [System/Document], [Date], [Reference], [URL if applicable]
```

The skill marks these comments as mandatory for all hardcoded inputs.